**Q: How does a research brief that takes minutes reach the browser in the Chat SDK × Managed Agents quickstart? Which webhook do I set up?**

None. The quickstart uses two held streams. First, `useChat` POSTs to `/api/chat`, and the Chat SDK web adapter keeps its response stream open until the handler returns. Second, inside the handler the bridge to Managed Agents holds an Anthropic SSE (server-sent events) stream open for the same turn. It forwards each `agent.message` with `thread.post()`, which the adapter writes onto the response as its own text part.

The acknowledgment renders within seconds, and the brief lands on that same response minutes later. There is no Anthropic webhook, no platform webhook and no `ANTHROPIC_WEBHOOK_SIGNING_KEY` in this quickstart.